**Before/after for a hand-built schema on `beta.messages.create()`?** Python, moving `anthropic` from 0.x to 1.x. I pass a `json_schema` dict for structured output.

The dict moves out of `output_format` and goes under the `"format"` key of `output_config`:

```python
# 0.x
client.beta.messages.create(..., output_format={"type": "json_schema", "schema": Order.model_json_schema()})

# 1.x
client.beta.messages.create(..., output_config={"format": {"type": "json_schema", "schema": Order.model_json_schema()}})
```

The schema contents stay the same. Check whether the call already passes `output_config`, for `effort` for example. If it does, add `"format"` to that existing dict so the other setting is preserved. Since `Order` here is a Pydantic model, `client.beta.messages.parse(..., output_format=Order)` is usually the better choice, because the helpers still take a class.